# Lab: label every workspace in a week of Claude Console cost data

**Objective.** Pull a detailed daily cost table for a Claude Console organization with the Python SDK, then put a name to each workspace in it. The lab uses the Usage and Cost Analytics API, which is in beta; the SDK sends the required headers and fetches later pages as the loop reads them.

**Part 1: fetch.** One request can group by seven dimensions at once.

```python
client = anthropic.Anthropic()

rows = client.beta.organization.analytics.cost.list(
    starting_at="2026-09-01T00:00:00Z",
    ending_at="2026-09-08T00:00:00Z",
    time_bucket_width="1d",
    group_by=[
        "workspace_id", "model", "service_tier", "context_window",
        "inference_geo", "cost_type", "token_type",
    ],
    limit=1000,
)

seen = set()
for row in rows:
    seen.add(row.group.workspace_id)
    print(row.starting_at, row.group.workspace_id, row.group.model,
          row.group.token_type, row.cost.amount)
```

Notice where each value lives. The day's start is `row.starting_at`, each dimension is an attribute of `row.group`, and the cost is `row.cost.amount`.

**Part 2: name the IDs.** Call List Workspaces without extra parameters and compare its IDs with `seen`. If the organization's default workspace had cost that week, its ID is in `seen` and absent from the list. The default workspace has a normal `wrkspc_` ID that appears on cost rows, but List Workspaces returns it only with `include_default=true`.

**Part 3: confirm.** Send the unmatched ID to Get Workspace. A response containing `"name": "Default"` identifies the default workspace.

**Part 4: isolate.** Repeat the cost request with that ID in the `workspace_ids[]` filter, which accepts it like any other workspace ID, to see the default workspace's spend alone.